**True or false: five claims about user profiles on cloud platforms**

A user profile stands for an end customer, and its ID attributes Claude requests to that customer.

**"Claude in Microsoft Foundry can create user profiles."** False. The `/v1/user_profiles` endpoints aren't available on Microsoft Foundry. For deployments hosted on Anthropic, profiles come from a Claude API organization, and sending one of their IDs before the organization link exists returns a `400`.

**"The Foundry link needs only our Anthropic organization ID."** False. For a deployment hosted on Anthropic, your Anthropic account team needs the Foundry resource's Azure tenant ID as well as the ID of the organization that creates the profiles. Wait for their confirmation afterward.

**"Azure-hosted Foundry deployments follow the same steps."** Don't assume so. Those steps describe deployments hosted on Anthropic. With a deployment hosted on Azure, talk to your Anthropic account team before sending user profile IDs.

**"A Claude API organization isn't the only possible home for profiles used on Amazon Bedrock."** True. For Amazon Bedrock and for Claude Models on Google Cloud (Google managed), an organization on Claude Platform on AWS can create them instead. The cost of that choice is that profiles on Claude Platform on AWS don't always report restrictions or bans.

**"On Claude Models on Google Cloud (Google managed), it's best to create the profile just before the first request."** False. A new profile can need a minute or longer to reach that platform, so create it when the end customer signs up.